**`/etc/claude-desktop/managed-settings.json` and the keys that turn off connections to Anthropic**

`/etc/claude-desktop/managed-settings.json` is one way to deliver configuration to Claude Desktop on third-party (3P) on Linux, including for an offline install. Don't put the keys that turn off connections to Anthropic in this file on their own. When the file holds only those keys, the app ignores the user's local configuration, including its inference provider, and tries to load claude.ai.